Save as Artifact and copy as image are two options that appear when a user hovers over a visual Claude has built in a Claude.ai conversation. Save as Artifact keeps the canvas interactive for later, so something like a draggable regression scatter can be used again. Copy as image produces a picture of the visual for dropping into notes.